**From a user's question to an external service and back to Claude**

Suppose a user asks something that depends on an external service. The service's result has to reach Claude, and the request has to reach the service first. An MCP client sits on that route: the query travels by way of the client to the external service, and what the service produces returns to Claude. This round trip is the request-response flow of the Model Context Protocol (MCP).